**Choosing among `create`, `parse` and `stream` for schema-shaped replies (Python SDK 1.x)**

The `anthropic` Python SDK 1.x offers three routes to structured output, meaning a reply that follows a schema. The choice depends on what defines the schema and whether the reply should stream.

**A Pydantic model defines the output, and streaming is not needed.** Call `client.beta.messages.parse(..., output_format=Order)`, where `Order` is the model class. This is usually better than assembling a schema dict by hand for `create()`. Pass no `stream` argument: `messages.parse()` and `beta.messages.parse()` lost it in 1.x. An old `stream=False` is simply deleted, and an old `stream=True` never streamed in the first place.

**A Pydantic model defines the output, and the call should stream.** Use the streaming helper, which accepts the same structured-output types:

```python
with client.messages.stream(..., output_format=Order) as stream:
    message = stream.get_final_message()
if message.stop_reason != "end_turn":
    raise RuntimeError(f"No structured output: {message.stop_reason}")
order = message.parsed_output
```

Confirm that `stop_reason` equals `"end_turn"` before touching `parsed_output`, and raise otherwise.

**The schema is a raw JSON-schema dict sent to `client.beta.messages.create()`.** Place the dict under the `format` key of `output_config`:

```python
client.beta.messages.create(..., output_config={"format": {"type": "json_schema", "schema": Order.model_json_schema()}})
```

Handing that dict to `output_format=` was the 0.x form, and the parameter is gone from `beta.messages.create()`. If the call already passes `output_config`, for example with `effort`, merge `format` into it.